An identity administrator at a retail group looks after several Claude Enterprise organizations and a Claude Platform organization for the developers. She wants one place to handle sign-in and directory settings for the whole company. Centralized management, generally available for Claude Enterprise as announced on November 5, 2026, provides it. A parent organization, which represents the company across its Claude Enterprise and Claude Platform organizations, gets its own admin console at admin.claude.com. There, admins manage company-wide settings once for the organizations under the parent, instead of from individual organization settings. Those settings include single sign-on, directory sync (SCIM), domain verification, groups, and Compliance API keys. The console also shows every organization under the parent in one place.